**Learning about a chat while reading its messages**

One request to Anthropic's Compliance API can tell you who created a chat (`user`), which model was selected (`model`), which organization and project it belongs to (`organization_uuid`, and `project_id`, which may be null), and how it is tagged (`tags`). The same response gives `id`, `name`, `created_at`, `updated_at` and a claude.ai link in `href`. A deleted chat shows its deletion time in `deleted_at` and has an empty `name`, while a chat that was not deleted has null in `deleted_at`. All of this arrives next to `chat_messages` from the Get chat messages endpoint.